**Why Claude Code may decline to stash during a teleport**

Suppose git tracks a file or link named `f`, and a folder now sits at that same path. Stashing this state risks losing the folder's contents for good. Claude Code guards against that loss when you bring a cloud session into your terminal with `/teleport` or `claude --teleport` and pick the stash option: it stashes nothing and touches neither the checkout nor the index. The refusal appears as an error beginning `Error: Nothing was stashed: "f" is now a folder in place of a tracked file or link`.